**Lecture notes: a tool that Anthropic specifies and you operate**

*Topic:* the text editor tool on Claude Platform.

**Idea 1: the schema is given.** Anthropic defines the tool's schema. A developer supplies the tool in a Messages API request, and a supported model such as `claude-sonnet-5-6` can then view and modify text files. The help becomes hands-on: files get changed, where otherwise changes would only be suggested. Code is the obvious material, but other text documents qualify too.

**Idea 2: deciding and doing are separate.** Claude selects among the commands `view`, `str_replace`, `create` and `insert`, and expresses its choice as a tool use request. Execution belongs to the developer's code. The term for this arrangement is *client-side*: the tool runs in the developer's environment.

**Idea 3: one task means several exchanges.** Because each command passes through the application, a job unfolds in turns. A view is requested, its result is returned, an edit is requested, and that result is returned as well. The last turn is Claude's complete account of what it found and which changes it made. Edits are possible but not certain, so that account may follow examination alone.

**Idea 4: example uses fall into four groups.**

- *Debugging* spans syntax errors through logic issues.
- *Refactoring* uses targeted edits to better the structure, readability and performance of code.
- *Documentation generation* adds docstrings, comments or README files.
- *Test creation* produces unit tests grounded in Claude's analysis of the implementation.

**For discussion:** if a refactoring request changes a file on disk, which party wrote the bytes? The application did, acting on Claude's request.